**I've reached the concluding lesson of "AI Fluency: Framework and Foundations" and can't find a separate reflection task. What am I supposed to do to wrap up?**

There is no separate one, because the exercise in that Claude Academy lesson also serves as its reflection component. The exercise is to have a meaningful conversation with Claude about the course and the AI Fluency Framework.

Get a copy of the framework from https://ringling.libguides.com/ai/framework, upload it to Claude, and start the discussion. The conversation gives you a chance to consolidate what you learned and to connect it to your ongoing development.